On a virtual machine at a chain of veterinary clinics, an appointment-booking agent failed overnight, and the developer searches the disk for a log file without finding one. The clinics use self-hosted Claude Managed Agents, where you run the server, its database, and the sandboxes yourself.

That server writes its log to standard error and keeps no log files. Docker, Kubernetes, or a service manager collects the log from standard error when the server runs under one of them, so the developer should read it through whichever system started the server.

To get the same lines into an OpenTelemetry collector too, set this environment variable for the server:

```bash
OTEL_LOGS_EXPORTER=otlp
```

The server then also sends its log lines to the collector. Those lines can identify people, so they bring that information into the collector with them.